A user may find that an attached `.env`, `.mcp.json`, or `CLAUDE.md` file is missing from a session after Claude Desktop moves to the Enterprise Admin Console. Configuration files like these are left out, as are files attached to Code sessions and files that didn't fit on a nearly full disk. The sessions themselves, from both the Claude tab and the Code tab, do arrive in their custom sidebar groups, tasks retain connected folders, and other Claude tab attachments come along. These rules belong to automatic import on version 5.11492.0 or later.